Nadia develops a dashboard for an events company. She needs customers to sign in with their Zoom accounts, but her app only makes outgoing calls and has no use for incoming notifications. Her question is how to keep the sign-in while staying calls-only.

In Zoom Rivet terms, she wants OAuth together with API-only behavior. The Rivet troubleshooting guide in the partner-built Zoom plugin of Anthropic's knowledge-work-plugins repository answers this under "API-only mode confusion". Disabling the receiver is the wrong route, because, according to the guide, `disableReceiver: true` disables OAuth flow behavior and OAuth expectations then fail.

The guide's advice is: "For OAuth + API-only behavior, use receiver-compatible configuration and relax webhook verification as documented." Nadia should therefore move from a disabled receiver to a receiver-compatible configuration, and loosen webhook verification in the documented way.